**An MCP App view appears inline although the server asked for the side panel**

On the web and in Claude Desktop, a view (a rendered instance of an MCP App's UI) can remain in the conversation even when its server asked Claude to open it in the side panel. Check four possible causes, which are not an exhaustive list. Other content may occupy the panel. The user may have closed a view from the same connector earlier in that conversation. The panel may be unable to open. The view may lack support for the `fullscreen` mode. The setting that makes this request is `preferredDisplayMode`, set to `fullscreen` in `_meta.ui` of the view's `ui://` resource.